**Q: Added examples to my Claude prompt. How do I check that it works? I ran it on one of the example messages, and it looked perfect.**

Test with messages that aren't in your examples. Send the prompt a few times, using a message from outside the example set each time. For every reply that Claude returns, check three things:

- The format and tone are the ones you wanted.
- Claude didn't make anything up.
- Claude didn't copy other details from your examples.

For a Claude Platform app that drafts replies to customer reviews, that means trying a few fresh reviews and reading each draft next to your sample replies.